**Q: I'm wiring up camera and mute buttons for my own user in a Zoom Video SDK web app. Which calls do those buttons need to make?**

They call methods on the media stream object, which you get from `client.getMediaStream()` after joining the session. In the Zoom Video SDK for Web, `startVideo()` and `stopVideo()` control your video, while `startAudio()`, `muteAudio()` and `unmuteAudio()` control your audio. The partner-built Zoom plugin's web reference awaits every one of these calls:

```javascript
const stream = client.getMediaStream();

await stream.startVideo();
await stream.stopVideo();

await stream.startAudio();
await stream.muteAudio();
await stream.unmuteAudio();
```

A camera button switches between the two video calls, and a mute button switches between `muteAudio()` and `unmuteAudio()`.